**Q: I manage Claude Desktop on 3P with Microsoft Foundry. When the provider's review of a shell command returns no verdict in a Manual mode session, does the command get blocked?**

Not by default. In Claude Desktop 19.39161.1 or later, **Manual** mode sessions in the Claude tab ask the inference provider to review shell commands, and for a command that gets no verdict, your `builtinToolPolicy` setting decides. Under the default, the command runs. One exception applies: Claude can refuse the command if the content of the request is what prevented the review, for example because the request was too long. If you set `Bash` to `"ask"` in `builtinToolPolicy`, Claude asks the user before running a command that has no verdict.